Every time a deploy goes out, a dashboard owner sees his capacity chart go flat, though the fleet keeps working. He suspects the chart and needs to know where it goes wrong.

A row in the example runner-infra triage reference of Anthropic's oncall-kit, fictional content with provenance "seen 1×: INC-149", explains the symptom under two conditions: the metric emits one series per pod, and a consumer reads the first series. In that case the consumer is usually reading a dead pod's last minutes, not the live fleet. The fix sits at the query. He aggregates across series with max or sum, so that the result covers all pods, and follows the row's rule to "never index into the series list."